**Q: I've built slash commands for Claude Code plugins but never hooks. What comes first when I add them?**

A: The hook-development skill in Anthropic's plugin-dev toolkit lays out a nine-step implementation workflow, and its first four steps get the hooks written:

1. Identify the events to hook into, such as PreToolUse, Stop or SessionStart.
2. Decide between prompt-based hooks, which are flexible and use LLM-driven decisions, and command hooks, which are deterministic and execute bash commands.
3. Write the hook configuration in `hooks/hooks.json`.
4. Create hook scripts for any command hooks.

Step four applies only to command hooks. The remaining five steps cover file references through `${CLAUDE_PLUGIN_ROOT}`, validation, two rounds of testing and documentation in the plugin README.